A performance-minded maintainer suspects that the readers in a recent real run of the healthcare plugin's contracts skill worked one after another instead of side by side. He wants evidence from the stored results.

In the contracts skill of anthropics/healthcare, reader agents have a narrow role: they handle only the rescue pass, which picks up what the toolless extraction passes can't finish, and surfaces with no CLI. They are launched as plain parallel Agent calls in one message, 10-wide (`getMaxToolUseConcurrency`).

The contracts `verify` skill gives a query for checking parallelism after a real run:

```
sql "SELECT worker, min(created_at), max(created_at) FROM findings WHERE run_id='<id>' GROUP BY worker"
```

Each row gives one worker's time window, from its first finding to its last. The windows should overlap. If they chain end-to-start, his suspicion is confirmed.